**Q: I installed a Claude Code plugin that comes with an MCP server, but it doesn't seem to be doing anything. How can I tell whether the server is actually up?**

Check its status from inside your Claude Code session. At the Claude Code prompt, type:

```text
/mcp
```

The `/mcp` command shows the status of the MCP server that the plugin bundles. A healthy server is listed as connected. If yours is configured but never reaches that state, the next thing to read is the error the server printed while it was starting. You get that by running `claude --debug` and opening the log file at `~/.claude/debug/<session-id>.txt`.